Covering the whole schema of Anthropic's Terraform provider means having some configuration that sets each path and some configuration that omits each optional path. Candidates for this are proposed from the baseline provider's schema, and only those the baseline (OLD) accepts are retained. The values to try are harvested from edge-case probes, from OLD's own error messages, and from attribute descriptions, where quoted literals, numbers, file paths and `Available values` are read. In `tfcompat`, part of anthropics/terraform-provider-anthropic, this process is the search step.